**I assumed the Zoom plugin's RTMS bot uses exponential backoff when its first signaling connection fails. Is that how it retries?**

No. In the Zoom plugin's RTMS (Real-Time Media Streams) bot example, `connectSignalingWithRetry(signalingUrl, sessionKey)` uses a fixed delay. It calls `connectSignalingSocket` up to `config.connection_max_attempts` times and sleeps for the same `config.connection_retry_delay_ms` between tries. The delay is skipped after the final attempt:

```javascript
if (attempt < config.connection_max_attempts) {
    const delay = config.connection_retry_delay_ms;
    console.log(`[SIGNALING] Retrying in ${delay}ms...`);
    await sleep(delay);
}
```

When every attempt has failed, the function throws `Failed to connect signaling WebSocket after ${config.connection_max_attempts} attempts`. Exponential backoff does appear in the example, but in its mid-stream reconnection handler, which runs after an established connection drops.